# Reading the object that `client.beta.deployments.create` returns

A scheduled deployment in Claude Managed Agents (beta) starts agent sessions on a cron schedule, and the object returned at creation shows how the platform understood the request. This Python SDK call creates one:

```python
deployment = client.beta.deployments.create(
    name="Weekly compliance scan",
    agent=agent.id,
    environment_id=environment.id,
    async_tools={"type": "enabled"},
    initial_events=[{"type": "user.message", "content": [{"type": "text", "text": "Run the weekly compliance scan."}]}],
    schedule={"type": "cron", "expression": "0 20 * * 5", "timezone": "America/New_York"},
)
```

The `async_tools={"type": "enabled"}` argument belongs on new deployments. It equips the session of every run with async tools, and those alter the way a client answers calls.

The response is a deployment object:

```json
{
  "id": "depl_01xyz",
  "status": "active",
  "paused_reason": null,
  "schedule": {
    "type": "cron",
    "expression": "0 20 * * 5",
    "timezone": "America/New_York",
    "last_run_at": null,
    "upcoming_runs_at": ["2026-05-09T00:00:00Z", "2026-05-16T00:00:00Z", "2026-05-23T00:00:00Z"]
  }
}
```

An `id` that begins with `depl_` marks the object as a deployment. In this response `status` is `"active"` and `paused_reason` is `null`. The `schedule` repeats the three submitted fields and adds two more, `last_run_at` and `upcoming_runs_at`.

The second of those is the one to inspect right away, because it lists the next fire times and so confirms whether the schedule parsed as intended. Here the timestamps are seven days apart, which fits a weekly job. Each falls at midnight UTC on a Saturday, which is 8:00 PM on Friday in New York on those dates. Actual execution is jittered and can come later than the listed time.